A monitoring and evaluation analyst notices that an automated marking tool at another nonprofit already had thousands of users, and asks why its team kept reworking it. The tool is Pratham's Anytime Testing Machine (ATM), a practice assessment system. Through the Second Chance program, which prepares young women who dropped out of school for India's 10th-grade board exam, the ATM had already reached more than 4,000 learners and auto-graded roughly 8,000 assessments across six Indian states. According to the Claude case study on Pratham, the system was still challenging to scale, for two reasons. Grading could be inconsistent, and there was no structured way to measure accuracy against curriculum standards. Pratham and Anthropic later calibrated the pipeline and measured grading against expert-reviewed benchmarks.